Before her 8:00 stand-up in New York, a product lead likes to read what changed in Slack and on GitHub. She wonders whether a sample briefing agent starts early enough, and whether it will bother her on Saturdays.

The daily-brief quickstart in the `anthropics/claude-quickstarts` repository runs on Claude Managed Agents as a scheduled deployment, meaning that it starts on a timetable with no server to keep alive. Its timetable is in the frontmatter of `agents/daily-brief/deployment.md`:

```yaml
schedule:
  type: cron
  expression: "32 7 * * 1-5" # weekdays at 07:32
  timezone: America/New_York
```

The `type` is `cron`, and the expression `"32 7 * * 1-5"` means weekdays at 07:32. The `timezone` of `America/New_York` says which clock that time follows. The run therefore fires at 07:32 New York time on weekdays, ahead of her meeting, and is not scheduled at weekends.